**Q: What order does Anthropic's nonprofit setup webinar use for configuring Claude?**

"Claude IT Setup for Nonprofits," an on-demand Anthropic webinar for nonprofit administrators, divides the work into five phases and presents them in the order they should be run:

1. Identity and sign-in
2. Data settings
3. Features
4. Launch
5. Bringing existing accounts into the organization

Sign-in and identity therefore come first, and data settings are handled before features. Launch is the fourth phase, and moving existing accounts into the organization is the final one. The session walks through this full path in sequence and shows where each control sits in the Claude admin console.